The lead agent for an online auction site sends its reviewer vague requests such as "check the bidding change", and the developer notices that the reviewer's whole description is "Reviews code". In a Claude Managed Agents (beta) multiagent session, the coordinator picks whom to spawn from each roster entry's name and `description`. Write that field for the coordinator to read: what the specialist does, which inputs to hand it, and what it reports back. A concurrency reviewer created with `client.beta.agents.create` in Python can use:

```python
description="Read-only reviewer for race conditions, deadlocks, lost updates, and retry/idempotency bugs. Give it the changed file paths and the invariants that must hold; it reports findings with file:line evidence. Spawn several on the same change for independent reviews."
```

The last sentence tells the coordinator that one rostered agent can be spawned several times on a single change to get independent passes.